`user:master`, Zoom's classic OAuth scope for a sub account's user information, reaches beyond core user records. Its list includes "Add assistants", "List user assistants", "Delete a user assistant" and "Delete user assistants", along with "List user schedulers", "Delete a scheduler" and "Delete user schedulers". It further covers uploading and deleting a profile picture and Virtual Background files, plus "Get user permissions" and "Get user summary". This mapping is from `classic-scopes.md` in the Zoom plugin of Anthropic's knowledge-work-plugins repository.